**Q: Mantle is part of Amazon Bedrock, so `"bedrock"` in `allowedProviders` should cover it. Correct?**

No, the Mantle endpoint has its own value, `"mantle"`. A Claude Code session that uses the Amazon Bedrock Mantle endpoint together with the Invoke API counts as using two providers, so both have to be in the managed list:

```json
{
  "allowedProviders": ["bedrock", "mantle"]
}
```

`allowedProviders` names the services a machine may reach Claude through, and Claude Code refuses a session on an unlisted provider at startup, at login, and at its next API contact. The setting works in Claude Code v2.1.285 or later.